After moving his tutoring site from a full-page Zoom meeting to one embedded in a panel, a developer finds that password-protected sessions no longer join. He had copied the old join arguments across unchanged.

A likely cause is the field name. In the Zoom Meeting SDK for Web, full-page Client View uses `passWord` with a capital W, while embeddable Component View uses lowercase `password`. The zoom-meeting-sdk-web skill in Anthropic's knowledge-work-plugins repository lists four required fields for Component View's `await client.join()`: `signature`, `sdkKey`, `meetingNumber` (a string or a number) and `userName`. For authentication the call also accepts `password`, `zak` (the host's ZAK token) and `tk` (a registration token). `userEmail` is optional.

```javascript
await client.join({
  signature,
  sdkKey,
  meetingNumber,
  userName,
  password,
});
```